**`HttpClient.getAlerts` in the Kotlin MCP weather server**

`HttpClient.getAlerts(state: String): List<String>` is a suspend extension function on Ktor's `HttpClient` in the Kotlin Model Context Protocol (MCP) weather server tutorial. It fetches a state's alerts from the National Weather Service API, parses them as `AlertsResponse`, and maps each alert feature to formatted text:

```kotlin
suspend fun HttpClient.getAlerts(state: String): List<String> {
    val alerts = this.get("/alerts/active/area/${state.uppercase()}").body<AlertsResponse>()
    return alerts.features.map { feature ->
        """
            Event: ${feature.properties.event}
            Area: ${feature.properties.areaDesc}
            Severity: ${feature.properties.severity}
            Status: ${feature.properties.status}
            Headline: ${feature.properties.headline}
        """.trimIndent()
    }
}
```